**What's a good stop condition for an autonomous agent's turn?**

*Experienced with pipelines, new to Claude Fable 5. I want "done" defined in the prompt.*

Allow two exits: the task is complete, or the agent is blocked on input that only the user can supply. The suggested system reminder for autonomous Claude Fable 5 pipelines closes with that rule plus a self-check:

```text
Before ending your turn, check your last paragraph. If it is a plan, an analysis, a question, a list of next steps, or a promise about work you have not done ("I'll…", "let me know when…"), do that work now with tool calls. End your turn only when the task is complete or you are blocked on input only the user can provide.
```

An ending that describes undone work therefore means more tool calls are due. Offering follow-ups once the task is finished stays fine under the same reminder.